Draining work ahead of an upgrade to self-hosted Claude Managed Agents has two finish lines. For workers that run outside the Kubernetes sandbox chart or the Compose stack, it's when no work item is `stopping`, after you gracefully stop each of their sessions through your own server rather than `api.anthropic.com`. For sessions in general, halt client messages first, interrupt the agent of any session that won't finish, and wait until none is running. A terminal pointed at your server checks that with `ant beta:sessions list --status running`.